**Q: Renamed a Claude API federation issuer, got a 409. Cause?**

The name is already taken. In Update Federation Issuer (`POST /v1/organizations/federation_issuers/{federation_issuer_id}`), the `name` parameter replaces the issuer's slug identifier, which must be unique within your organization, and a duplicate returns HTTP 409. Choose a slug that isn't in use. A valid `name` consists of lowercase letters, digits and hyphens and is 1 to 255 characters long, so uppercase letters and spaces don't fit. This body renames the issuer, which is your registered external OIDC identity provider:

```json
{"name": "github-actions"}
```